Tracking progress and tracking threads are separate jobs when you monitor a workflow run (the execution of a program an agent wrote) in Claude Managed Agents (beta). Progress comes from the run's phase events. Nothing links the two views, since neither events nor fields report a thread's phase. For the thread view, keying on `agent_name` could merge distinct threads, as threads in the same run may share it. The identifier to key on is `session_thread_id`.